**Letting clients see that a server supports Tasks**

Nadia runs a video-transcription server on the Model Context Protocol (MCP) and has added an optional capability beyond the core protocol. So far she mentions it only in her README, which connecting software never reads.

What she added is the Tasks extension, identified as `io.modelcontextprotocol/tasks`. In MCP revision `2026-07-28`, a server advertises it in the result of `server/discover`, the method that every server MUST implement:

```json
{
  "capabilities": {
    "tools": {},
    "extensions": {
      "io.modelcontextprotocol/tasks": {}
    }
  }
}
```

The identifier sits in the `extensions` map under `capabilities`, next to `tools`. Its value is an empty object, which indicates support with no additional settings. A client that calls `server/discover` now finds the extension listed. Calling that method is optional for clients, so Nadia cannot assume that every client has read the result.